**Hold the new server certificate until an Owner has acted**

A freshly created certificate authority (CA) is not yet ready to have its certificates deployed on a Claude Enterprise MCP tunnel that uses your own server certificate. An Owner has to be involved first, so that the CA becomes part of the tunnel. Only afterward do you renew and roll out certificates signed by it. The procedure calls this gate "Add the new CA to the tunnel."